MCP clients and MCP servers are usually not built by the same project. An MCP server exposes a service's capabilities to AI models, an MCP client connects to MCP servers, and real-world work typically implements one or the other. The CLI chatbot in Claude Academy's course "Claude with Google Cloud's Vertex AI" departs from that pattern: it builds both components purely for educational purposes, so that learners understand how the two communicate and work together.